# Design note: baseline Claude Code policy for a fleet without MDM

**Context.** Our developers run Claude Code on unmanaged devices, and the organization is on Claude for Enterprise.

**Delivery.** We use server-managed settings, which Claude Code fetches from Anthropic's servers and which are available on Claude for Teams and Claude for Enterprise. They are the best fit for organizations without mobile device management (MDM) or with unmanaged devices. If we enroll devices in MDM later, we should reconsider: endpoint-managed settings, deployed to the devices themselves, give stronger security guarantees there, as the OS can protect the settings file from user modification.

**Baseline.**

```json
{
  "permissions": {
    "deny": [
      "Bash(curl *)",
      "Read(./.env)",
      "Read(./.env.*)",
      "Read(./secrets/**)"
    ],
    "disableBypassPermissionsMode": "disable"
  },
  "allowManagedPermissionRulesOnly": true
}
```

Three effects follow. The deny list is enforced, `bypassPermissions` mode is turned off, and the permission rules from developers' settings that apply are limited.

**Known gaps.** A command written as `sh -c 'curl …'` is missed by `Bash(curl *)`. The files named in the `Read` rules can still be opened by scripts and MCP servers while those rules stand alone.

**Planned work on auto mode.** Auto mode relies on a classifier, and an `autoMode` block in the same server-managed JSON tells that classifier which repos, buckets, and domains we trust. Because those entries change what it blocks, we will draft the block only after reviewing the warnings that the Configure auto mode documentation gives for `environment`, `allow`, `soft_deny`, and `hard_deny`.